Bringing an agent's output from a Claude Managed Agents session (beta) onto local disk takes three Python calls: list the session's files, fetch one by ID, and save it. The listing goes through the beta client with the beta header, whereas the fetch uses `client.files.download`, followed by `write_to_file` on the result. This example saves the first listed file as `output.txt`:

```python
files = client.beta.files.list(scope_id="sesn_abc123", betas=["managed-agents-2026-04-01"])
file_id = files.data[0].id
content = client.files.download(file_id)
content.write_to_file("output.txt")
```